**Code map playground layout: what goes where?**

The code map template of the playground skill, in the Playground plugin of Anthropic's claude-plugins-official repository, uses two columns. The left column holds the controls: view presets, layer toggles and connection type filters. Under them sits a Comments list, headed with a count, showing the user's comments with delete buttons. The right column holds the SVG canvas, where the architecture appears as nodes and connections, with zoom controls and a legend in the bottom-left corner. Below the canvas is the prompt output, the generated text meant for Claude, along with a Copy Prompt button.